**Hackathon's over, how do I shut the workspace down?**

*We made a throwaway Anthropic workspace for an internal hackathon and nobody needs it now. I'd like to close it out from a script rather than click around. What's the operation called?*

It's called `archive`. The Admin API retires a workspace with that verb on the `/v1/organizations/workspaces` resource. In the Python SDK the method is `client.beta.organization.workspaces.archive`, and in the CLI the command is `ant beta:organization:workspaces archive`.

The SDK's other workspace methods are `create`, `retrieve`, `list` and `update`, so a script can use `list` to find the hackathon workspace before archiving it. The Admin API appears under `client.beta.organization` in SDK releases from August 26, 2026 on, so check your version if the accessor is missing.